**`text`, `tool_use` and `tool_result`** are the three values of `type` that discriminate content blocks in messages from the Claude Compliance API's local session messages endpoint. The claude.ai chat-messages endpoint uses the same discriminator values, but the block shapes differ in two ways. The tool variants in local session messages omit `integration_name` and `mcp_server_url`, and `text` blocks carry a `truncated` flag.

```json
{"type": "text", "text": "Run the tests.", "truncated": false}
```